**I've tried AI coding tools before and they hand me a chunk of code and leave the rest to me. Is Anything's agent the same kind of thing?**

No, the scope is wider. Anything's AI agent, built on Claude and the Claude Agent SDK, takes on whole product-building workflows from start to finish and does not stop at isolated code snippets. It handles the full build: databases, backend logic, mobile deployment, App Store submission and payments. Anthropic's case study on Anything names this scope as the thing that separates the product from simpler code-generation tools. It is also why the product fits non-technical users, since the agent does the deployment and payment work along with writing the code.